**One host waved through, another shut out**

Marcus runs a packaging agent whose confined shell commands should reach the team's package host without asking, and should never reach an old upload host.

The TypeScript Agent SDK's `SandboxNetworkConfig`, set under `network` in the `sandbox` option of `query()`, has a list for each. `allowedDomains` names domains that sandboxed processes can access without approval. `deniedDomains` names domains they cannot access, and it takes precedence over `allowedDomains`. Both default to `[]`:

```typescript
sandbox: {
  enabled: true,
  network: {
    allowedDomains: ["packages.example.com"],
    deniedDomains: ["uploads.example.com"]
  }
}
```

Marcus should know one limit. The built-in sandbox proxy enforces `allowedDomains` based on the requested hostname, and by default it doesn't terminate or inspect TLS traffic, so techniques such as domain fronting can potentially bypass the list. The secure deployment guide covers configuring a TLS-terminating proxy.